The MailerLite plugin for Claude includes eight tools for email campaigns, named in its Claude marketplace listing in this order:

- `create_campaign`
- `get_campaign`
- `list_campaigns`
- `update_campaign`
- `delete_campaign`
- `schedule_campaign`
- `cancel_campaign`
- `get_campaign_subscribers`

Going by their names, they cover creating, retrieving, listing, updating, deleting, scheduling and canceling campaigns, along with getting a campaign's subscribers.